**Success criteria of the MCP File Uploads Working Group**

The Model Context Protocol (MCP) File Uploads Working Group measures success by four criteria. An SEP (specification proposal) defining the file input descriptor and wire encoding must be accepted. Reference implementations must exist in at least two Tier-1 SDKs, with the TypeScript SDK planned first. At least one production host must render a native file picker from the descriptor. Finally, conformance tests must cover the new schema keyword.